Custom commands and chat reach a Zoom Video SDK application on Windows through five methods of the C++ callback interface `IZoomVideoSDKDelegate`, per the partner-built Zoom plugin in Anthropic's knowledge-work-plugins repository. A command string and its sender arrive in `onCommandReceived`, and the command channel's connection outcome in `onCommandChannelConnectResult`. A new message is passed to `onChatNewMessageNotify`, a deletion (`msgID` and `deleteBy`) to `onChatMsgDeleteNotification`, and a privilege change to `onChatPrivilegeChanged`. Only the three chat methods begin with an `IZoomVideoSDKChatHelper*`.

```cpp
virtual void onCommandReceived(IZoomVideoSDKUser* sender, const zchar_t* strCmd) = 0;
virtual void onCommandChannelConnectResult(bool isSuccess) = 0;
virtual void onChatNewMessageNotify(IZoomVideoSDKChatHelper* pChatHelper,
                                   IZoomVideoSDKChatMessage* messageItem) = 0;
virtual void onChatMsgDeleteNotification(IZoomVideoSDKChatHelper* pChatHelper,
                                        const zchar_t* msgID,
                                        ZoomVideoSDKChatMessageDeleteType deleteBy) = 0;
virtual void onChatPrivilegeChanged(IZoomVideoSDKChatHelper* pChatHelper,
                                   ZoomVideoSDKChatPrivilegeType privilege) = 0;
```